**Recording driver interventions in Python and TypeScript**

Blocked navigations and dismissed native dialogs each get an entry in `state_changes`, the list of changes in a browser driver's state report. In TypeScript, the entries are objects with a `type`: `{ type: "navigation_refused" }` for a blocked navigation, and `{ type: "dialog_dismissed", kind, message }` for a dialog. The Python equivalents are `anthropic.tools.browser.BetaNavigationRefused()` and `anthropic.tools.browser.BetaDialogDismissed(kind=..., message=...)`. These forms apply to Claude's browser toolset class, which is in beta in both SDKs.